**Q: I assumed `model` on a Claude Managed Agents agent is always just a string ID. A teammate's config has an object there. Is that a bug?**

Your teammate's config is valid. The `model` field of a Managed Agents agent object accepts a Claude model ID in two forms: a bare string, or an object shaped `{id, speed?, effort?, inference_geo?}`, where the question marks mean optional. The string form names the model only:

```json
{"name": "Triage agent", "model": "claude-opus-5-6"}
```

The object form puts the ID in `id` and adds settings next to it:

```json
{"name": "Triage agent", "model": {"id": "claude-opus-5-6", "effort": "high"}}
```

Here `effort` sets the effort level. The `speed` key selects fast mode on a model that has it, and `inference_geo` pins the geography serving model requests on a model that supports such pinning.